**How to Run a Production Lens Audit**

The Production Lens Audit is an exercise in Claude Academy's AI Fluency for Creative Work course. It tests one specific AI tool against one specific project, using the three Production Constraints. These are the baseline costs of making creative work: Time, Effort and Resources.

1. **Choose one real project.** The audit is done on actual work of your own practice, one project at a time.
2. **Split it into its real stages.** List the stages that the project actually goes through.
3. **Name the costs of each stage.** For every stage, write down the Time, the Effort and the Resources it takes. This gives you the baseline for the comparison that follows.
4. **Select a single AI tool.** Audit a particular tool, not AI in general.
5. **Map the tool's effect stage by stage.** Answer four questions at each stage:
   - What does the tool lower?
   - What does it raise?
   - What does it shift?
   - What does it introduce?
6. **Weigh the result.** Set the new costs and the shifted costs beside the savings, then decide honestly whether they come out smaller or larger than what the tool saves.

The last step can go either way. The audit does not assume that the tool pays off, and a finding that the new and shifted costs exceed the savings is a valid result for that tool on that project.

The lesson pairs the exercise with a reflection question: of the new constraints that AI introduces, which one applies most to you and your creative work?